File frames, the requests that Inference hooks file checks send to an organization's AI security server, go out when a member attaches a covered file on claude.ai. Sending the message is not the trigger. Organizations that turn on this Claude Enterprise beta should tell their members about the timing, so that members know the file's details are shared with the server at the attach step.